A platform developer at a game studio is building an internal dashboard. She has the identifier of one credential her team uses with Claude and wants the dashboard to show details about it. A colleague asks whether the same lookup could also recover the secret string he misplaced.

Retrieve API Key, in the Claude API's beta organization API, handles the first request. It returns information about a single API key in the organization, looked up by its ID:

```
GET /v1/organizations/api_keys/{api_key_id}
```

It is an Admin API endpoint, so the request requires an Admin API key. It is intended for programmatic key management, which fits a dashboard. The colleague's request is a different matter: the endpoint never returns the key's secret value, so he cannot get the string back this way.